Vouch: An Overview of the Plugin and Its Parts

Vouch is a plugin listed in the Claude plugin marketplace at claude.com/marketplace/plugins/vouch, under the tagline "Stage. Verify. Promote." Its developer tier is Verified, a label given to plugins whose developer has had their identity verified by Anthropic.

The listing names ten components in two groups. The first group has seven: vouch-init, vouch-promote, vouch-resume, vouch-run, vouch-status, vouch-verify and vouch-witness. The second has three: vouch-adversary, vouch-judge and vouch-stage.

A vouch project is built around a pipeline, a series of stages described in a file called pipeline.md. That file comes from vouch-init, which scaffolds a new pipeline project in the style of an interview. Besides pipeline.md, vouch-init produces an initial state file, and it can add two optional files: budget.json, which serves as a wallet, and checklist.md, which serves as a witness template.

Execution belongs to vouch-run. It takes the stages in sequence and debits the budget for each one. The work of a stage is done by the vouch-stage subagent, which vouch-run spawns for that purpose. As an optional step, vouch-run calls vouch-adversary, the component that verifies claims, on any Claim objects.